# Matter Workspaces Off and On: Two Ways `pia-generation` Runs

The `pia-generation` skill in the privacy-legal plugin of anthropics/claude-for-legal drafts a Privacy Impact Assessment (PIA). It is intended for requests such as "write a PIA", "privacy impact assessment for", "do we need a PIA for this" or "privacy review this feature", and for any description of a new data processing activity. The context it draws on depends on the `## Matter workspaces` setting in the practice-level CLAUDE.md.

| | Disabled (`Enabled` is `✗`) | Enabled |
|---|---|---|
| Default | This is the default for in-house users. | This is not the in-house default. |
| Context | The skill uses practice-level context, and the matter machinery is invisible. | Claude is told to load the active matter's `matter.md` for matter-specific context and overrides. |
| No active matter | The question does not arise. | The skill asks the user to run `/privacy-legal:matter-workspace switch <slug>` or say `practice-level`. |

Enabling the setting brings two further instructions. Outputs go to `~/.claude/plugins/config/claude-for-legal/privacy-legal/matters/<matter-slug>/`, and Claude is never to read another matter's files unless `Cross-matter context` is `on`.

The skill also has a step that looks for earlier work before a new PIA is written. It scans the outputs folder for anything on the same feature, processing activity or counterparty. Results from `use-case-triage` supply a risk rating, mandatory conditions and called-out concerns, which serve as the PIA's entry point. Earlier `pia-generation` outputs are collected too, along with `dpa-review` outputs for vendors in scope, whose findings inform the analysis of subprocessor, cross-border and retention risk. Whatever prior output turns up is cited in the new PIA.